Good work begins as a rough idea and gains its form through conversation, iteration and building, according to Anthropic. From that premise, the company described a role for Claude that goes beyond supplying answers and involves remaining with the user during the messy stages of thinking and making. Anthropic's name for this role, given in an article about the Claude apps dated November 20, 2025, was "thinking partner."